# Decision guide: how should your Claude Code installation update?

**You want new features and support for new models on release.** Leave `autoUpdatesChannel`, the setting that picks the release channel for auto-updates and `claude update`, at its default of `"latest"`.

**You want to avoid releases with major regressions.** Choose `"stable"`, which skips them and typically runs about one week behind. A native installation can drop to an older version when you switch, unless you also pin `minimumVersion`.

**You installed with Homebrew, apt, dnf or apk.** The setting isn't what chooses your channel. With Homebrew, the `claude-code` cask follows stable and `claude-code@latest` follows latest. With apt, dnf and apk, the repository decides.

**You want no background updates.** Add this to `settings.json`:

```json
{
  "env": {
    "DISABLE_AUTOUPDATER": "1"
  }
}
```

On a native or npm installation, run `claude doctor` to verify. The `Auto-updates` line should read `disabled (set by env: DISABLE_AUTOUPDATER)` rather than `enabled`.

**You distribute Claude Code yourself and users must keep your version.** Set `DISABLE_UPDATES` instead of `DISABLE_AUTOUPDATER`. It blocks `claude update` and `claude install` as well.

**You want an update right now.** Skip the wait for the next background check:

```bash
claude update
```

| Output | Meaning |
|---|---|
| A line ending in `to version <new version>` | An update installed |
| `Claude Code is up to date (<version>)` | You already have the newest version |
| `Claude is up to date!` | Reported instead by installs that Homebrew, WinGet or apk manage |